**SMART EHR launch flow: code exchange and token response**

The SMART on FHIR EHR launch flow ends with the authorization server redirecting back to the app with `code` and `state`. The app posts the code to the token endpoint and receives an access token together with launch context. The fhir-developer skill in Anthropic's Claude for Healthcare plugin shows the request and response:

```
POST https://auth.hospital.org/token
Content-Type: application/x-www-form-urlencoded

grant_type=authorization_code&
code=auth_code_here&
redirect_uri=https://app.example.com/callback&
client_id=my-app
```

```
{
  "access_token": "eyJ...",
  "token_type": "Bearer",
  "expires_in": 3600,
  "scope": "launch patient/Patient.rs patient/Observation.rs",
  "patient": "123",
  "encounter": "456"
}
```